**`status.healthy` and the storage events share a blind spot**

`status.healthy` from the Claude Admin API, along with the `external_storage.failed` and `external_storage.recovered` events from Claude API organization webhooks (beta), rests on Anthropic's daily check of a customer-owned storage bucket. When writes fail and work again between two checks, you might get neither event, and the field stays unchanged. Add two signals of your own: watch for objects arriving in the bucket while you send requests, and catch up on missed events at a regular interval.